`limit` can't be used to detect the end of a Claude Platform user profile list. A response may contain fewer profiles than `limit`, or none at all, while further pages remain. The stopping condition is `next_page`: continue requesting pages until its value is `null`. This holds, for example, when you list profiles to find those that Anthropic has restricted or banned.